A knowledge graph, in T-Mobile's engineering practice, is a map of how a system works and what it connects to. According to Anthropic's December 17, 2026 article, T-Mobile's teams start their work by asking Claude to build one. Before changing any code, they use the map to understand how neighboring applications behave and to identify dependencies. Most of this work happens in Claude Code, directly in the terminal where engineers already work.